Before a large migration across a monorepo, a platform engineer keeps adding "use plenty of agents for this" to her prompts in Claude Code. She would like to state that preference once.

The `workflowSizeGuideline` setting does this. It sets the agent count Claude aims for in the dynamic workflows it writes, and it takes one of four strings:

* `"small"`: fewer than 5 agents
* `"medium"`: fewer than 10 agents
* `"large"`: fewer than 50 agents
* `"unrestricted"`: no guideline, so Claude sizes the workflow to the task

For the migration she could add this to any Claude Code settings file:

```json
{
  "workflowSizeGuideline": "large"
}
```

Claude Code sends the value to Claude as advice. It is not an enforced cap, so she should not treat 50 as a limit that Claude Code guarantees.